**Q: Which method shows the change history of a Claude Managed Agents memory store?**

Use `client.beta.memory_stores.memory_versions.list(...)` in the Anthropic Python SDK. A memory store is the persistent set of files that you attach to sessions, and each write to it is kept as an immutable version along with the session that made it. Listing versions is how you review that history.

This differs from `client.beta.memory_stores.memories.list(store.id, view="full")`, which lists the files in the store with ID `store.id` and includes their content. Reach for that call to see what the store holds, and for `memory_versions.list` to see how it changed. Both belong to the Claude Managed Agents public beta and require a recent SDK release, such as `anthropic>=0.91.0`.